# Architecture memo: flattening a two-tier audit design

**To:** Platform team
**Re:** Dependency-audit agent on Claude Managed Agents (beta, `managed-agents-2026-04-01`)

The whiteboard plan had a top coordinator delegating to a frontend lead and a backend lead, each of which would delegate to its own scanners. Claude Managed Agents does not accept that shape. Within a multiagent session only the session's coordinator delegates, and depth greater than 1 is a validation error.

The check happens when the coordinator is created or updated. If its roster (the agents declared for it to delegate to) contains an agent that has `multiagent` set, the request fails. Both leads have that field today. Changing their `multiagent` type would not help, since either type is rejected, and neither would disabling their dynamic workflows.

**Revised structure.** One coordinator, with the scanners directly on its roster and no `multiagent` field on any scanner.

**Passing on what the leads knew.** The coordinator now has to give each scanner its scope. It can state the scope in the delegated message, or write it to the filesystem that all threads share. Short scopes go in the message, and the long package lists go to disk with the path named in the message.

**Keeping the roster closed.** The coordinator uses the `multiagent_20261001` type, and we want it limited to our scanners. We set `subagents.inline_agents` to `{"type": "disabled"}`, which stops delegation to agents the coordinator defines itself and leaves the roster working. We avoid `subagents: {"type": "disabled"}`, because that turns the roster off too. Workflows remain on for large audits, so `inline_agents` is also disabled under `workflows`, with the scanners listed in `workflows.predefined_agents`.